**We run gateway SSO on `inferenceGatewayOidc` and `inferenceGatewayOidcAuthFlow`. What replaces them, and do we need to migrate now?**

Both keys are deprecated in Claude Desktop on third-party (3P). The replacements are:

- `inferenceGatewayOidcAuthFlow`, which picks the browser or broker sign-in flow, gives way to `inferenceIdpAuthFlow` used together with `inferenceIdpOidc`.
- `inferenceGatewayOidc`, which describes the identity provider, gives way to `inferenceIdpOidc` with `inferenceCredentialKind: "external-idp"`.

Timing depends on your fleet. Switch once every desktop is on a release that reads the new keys; `inferenceIdpAuthFlow` and `inferenceIdpOidc` both date from 2.7032.0. Until then you can stay where you are, because the original keys keep working and no end date has been set.